Opus 4.6, Opus 4.5 and Haiku 4.5 demand the longest prefix in Claude prompt caching: 4096 tokens before anything is stored. The older Opus 4 needs just 1024, so the minimum is not monotonic across generations and can't be guessed from a version number. As a consequence, a 3K-token prompt that caches on Claude Opus 5, Opus 4.8 or Sonnet 4.6 silently fails to cache when it is sent to Opus 4.6 or Haiku 4.5.